**Updating the `tunnel-tls` Secret on Helm**

`tunnel-tls` is the Secret that `serverCertSecret` names on a Helm install of a Claude Enterprise MCP tunnel that uses your own certificates. Updating it is how a renewed server certificate reaches that install. Run the command from the directory that holds the new `tls.crt` and `tls.key`. If the install has another install name, use it in place of `mcp-tunnel`.

```bash
kubectl -n mcp-tunnel create secret generic tunnel-tls \
  --from-file=tls.crt --from-file=tls.key --dry-run=client -o yaml |
  kubectl -n mcp-tunnel patch secret tunnel-tls --patch-file /dev/stdin
```